A person pressing "Run all" on the dashboard, an agent calling `window.__verify.runAll()` and CI executing the vitest matrix with `bun run verify` all receive results in one vocabulary in Anthropic's Verifiable React sample (anthropics/cwc-workshops). A verdict is one of `PASS | FAIL | BLOCKED | SKIP`, while each individual check carries the mark `ok`, `fail`, `warn` or `probe`. Underneath, the runner mounts, acts, verifies and reaches a verdict, and all three consumers go through the same function, `runFixture()`.